**Q: Does an official MCP extension have to have a working group behind it?**

It is expected, at the level of SHOULD and not MUST. SEP-2133, the Model Context Protocol (MCP) extensions proposal created on 2025-01-21, says official extensions SHOULD have an associated working group or interest group, so either kind of group satisfies it. The group has two purposes: guiding the extension's development and gathering community input. The rule for experimental extensions, the incubation pathway inside the MCP organization, is stricter, since those MUST be associated with a Working Group or Interest Group. SEP-2133 is a Final proposal kept as a historical record, and the current MCP specification holds the authoritative requirements.